A subtitle-translation service is drafting its cost model. The team plans to tune how hard Claude reasons from one request to the next, and its spreadsheet assumes the long style guide and the conversation stay reusable whatever the tuning.

That assumption is unsafe on the Claude API. The thinking settings and the effort level are part of the prompt, so changing them changes what the prompt cache holds. How much is lost varies: changing `thinking.type` or `budget_tokens` misses the cache for messages and can miss it for tools and system prompt depending on the model, while a top-level effort change can miss for messages.

The rule for planning is simpler than those details. Treat any change to the thinking type, the budget or the top-level effort as invalidating the whole cache, and hold those three steady across requests that should hit it.